The `tools` factory of `EnvironmentWorker`, the SDK worker for self-hosted sandboxes in Claude Managed Agents (beta), is how custom tool implementations get registered. It returns your tools together with the built-in toolset. Go calls this factory `ToolsFunc`. The Python argument looks like this, where `get_order_status` is a tool you implemented:

```python
tools=lambda env: [*beta_agent_toolset_20260401(env), get_order_status]
```

The built-in toolset needs one import:

```python
from anthropic.lib.tools.agent_toolset import beta_agent_toolset_20260401
```

Only the Python, TypeScript and Go SDKs include `EnvironmentWorker`.